**I'm evaluating MCP authorization and want a reading list. What existing standards does it rest on?**

Authorization in the Model Context Protocol (MCP), whose OAuth flow is for HTTP-based transports, builds on eight specifications:

1. OAuth 2.1 (`draft-ietf-oauth-v2-1-13`) is the core authorization framework.
2. RFC 9728 defines Protected Resource Metadata.
3. RFC 8414 defines Authorization Server Metadata.
4. OpenID Connect Discovery 1.0 is the alternative to RFC 8414.
5. RFC 8707 defines Resource Indicators.
6. RFC 9207 defines Authorization Server Issuer Identification.
7. The OAuth Client ID Metadata Document draft (`draft-ietf-oauth-client-id-metadata-document-00`) covers client IDs that are URLs.
8. RFC 6750 defines Bearer Token Usage.

MCP's own Authorization specification holds the full requirements.